The Meridian AI plugin, according to its Claude marketplace listing, gives access to Meridian data directly from Claude. The listing says this works "without spreadsheet exports or copy/pasting context." It names five kinds of material that the plugin can query: deal history, IC decisions, relationships, documents and reports.